**Q: What is miller-demo.md in the Claude for Financial Advisors repo?**

It is a fictional sample client document titled "Quarterly Review Prep — Jordan & Casey Miller". The file is at `skills/onboarding/references/miller-demo.md` in Anthropic's GitHub repository anthropics/claude-for-financial-advisors, which holds the Claude for Financial Advisors plugin, a set of ready-to-run workflows for Claude Cowork. The document shows what the plugin's `/pre-meeting` skill, which builds a client review prep doc, produces for a real household once an advisor's systems are connected. The Millers are invented, and their names, figures and dates are illustrative.